If your application keeps a reference link in its system prompt and wants Claude to read that page, copy the link into a user message too. Without the copy, the web fetch tool on Claude Platform cannot retrieve it, since appearing only in the system prompt is not enough. An address that shows up only in text Claude wrote is equally out of reach. Both limits come from the tool's URL validation, the security rule about where a fetchable address must have appeared.